**Is `ANTHROPIC_WORKSPACE_ID` something I have to set in GitHub Actions? Our Claude federation rule spans two workspaces.**

Yes. The workspace ID is required when the federation rule covers multiple workspaces, which is your case. A job using Workload Identity Federation (WIF), which swaps GitHub's identity token for an Anthropic access token, carries four IDs plus the token file path in its `env`:

```yaml
env:
  ANTHROPIC_FEDERATION_RULE_ID: fdrl_...
  ANTHROPIC_ORGANIZATION_ID: 00000000-0000-0000-0000-000000000000
  ANTHROPIC_SERVICE_ACCOUNT_ID: svac_...
  ANTHROPIC_WORKSPACE_ID: wrkspc_...
  ANTHROPIC_IDENTITY_TOKEN_FILE: /tmp/gha-jwt
```

The rule ID starts with `fdrl_`, the service account ID with `svac_`, and the workspace ID with `wrkspc_`. The organization ID is a UUID, shown on the Organization page of the Claude Console (`platform.claude.com/settings/organization`). The last variable names the file where a workflow step writes GitHub's token for the SDK to read.